**Comparison: how three Claude Platform surfaces export OpenTelemetry traces**

Anthropic's Claude Platform can emit OpenTelemetry (OTel) traces, which are standardized records of the steps an agent takes, from three places. All three can send their data to any OTel tool, but they differ in what a developer has to do first.

| Surface | Setup for trace export |
|---|---|
| Claude Managed Agents | Needs a destination in the Claude Console |
| Messages API | Needs a destination in the Claude Console |
| Anthropic SDKs | Export traces automatically |

The dividing line falls between the SDKs and the other two. A team running Claude Managed Agents or tracing the Messages API has a configuration step in the Claude Console, where it adds the destination that should receive traces. The SDKs do their exporting automatically.

On the receiving side, the requirement is the same regardless of origin. Claude traces work with any OpenTelemetry tool that accepts a standard OTLP endpoint, OTLP being the OpenTelemetry protocol. They also conform to the OpenTelemetry GenAI semantic conventions, a shared scheme for describing generative AI activity in trace data. Because of that, data from Claude and data from other providers work in the same tools and dashboards.